**Runbook review: creating a CMEK key in the AWS KMS console**

A teammate drafted these steps for creating a customer-managed encryption key (CMEK) for Claude Platform on AWS:

```text
1. KMS console > Customer managed keys > Create key
2. Symmetric, Encrypt and decrypt, origin KMS, multi-Region
3. Alias: anthropic-cmek
4. Select our admin role as key administrator
5. Select key users; add an entry under Other AWS accounts
6. Append our statements to the policy shown in the wizard
```

**Line 2.** The key type, the key usage and the KMS key material origin are correct. Regionality must be **Single-Region key**.

**Line 3.** The alias is fine.

**Line 4.** Leave key administrators empty. The prepared key policy already gives the AWS account full admin control.

**Line 5.** Select no key users and put nothing under **Other AWS accounts**. The needed access is already granted by the prepared policy.

**Line 6.** At **Edit key policy**, click **Edit** and overwrite the entire policy with ours instead of appending. Then click **Next** and **Finish**.

**Missing step.** Open the new key and copy its ARN, which the person adding the key in Claude needs.

An AWS CLI alternative creates the key in one command, reading the policy saved as `key-policy.json`:

```bash
aws kms create-key \
  --region <REGION> \
  --description "Anthropic CMEK" \
  --key-usage ENCRYPT_DECRYPT \
  --policy file://key-policy.json
```

In that case the ARN to pass along is `KeyMetadata.Arn` in the output.